Configuring an identity provider to issue client assertions (the JWTs that authenticate your app) for signing in with Claude (beta) requires an exact value for the `aud` claim. You get that value from the Claude Console. Select the provider and set the token match on the app's **Client authentication** tab, then click **Save**. The tab then displays it under the label **Expected audience**.